**Can someone show me what a "goal" looks like in Claude Duet compared with an ordinary request?**

A webinar makes a good example, because a request to the proactive agent Claude Duet can grow through three sizes.

- **A task** is one ask: "Write the webinar invite."
- **A routine** repeats: "Send me the sign-up count each morning."
- **A long-standing goal** names the outcome and leaves room to adapt: "Help me get 200 webinar sign-ups by May 6. Draft a plan for the materials, promotion, and follow-up. Check the count each morning, and if it's low, work out what to try next."

The goal version includes a number, a date, a request for a plan, a recurring check, and an instruction for what to do when results fall short.